**Why the switch to an organization's catalog depends on a local file**

An IT administrator named Tomasz rolls out the company's approved add-on catalog for Claude Code. On one engineer's laptop the old catalog of the same name stays in place, and the engineer sends him this message:

```text
The list of installed plugins (installed_plugins.json) could not be read, so marketplace "<name>", which managed settings declare, cannot be taken back from another source
```

In Claude Code, such a catalog is called a marketplace, and plugins are installed from it. Before Claude Code replaces a user's marketplace with the one the organization declares in managed settings, it reads `installed_plugins.json`. On this laptop that read failed, so the replacement didn't happen.

Tomasz therefore looks at the engineer's `~/.claude/plugins/installed_plugins.json`. He has the engineer run `claude plugin list` in the shell first, get the file readable again, and then start a new interactive session.